**The validate-data skill: an overview**

Anthropic's anthropics/knowledge-work-plugins GitHub repository contains a Data Analyst plugin, designed primarily for Cowork, Anthropic's agentic desktop application, though it also works in Claude Code. One of its skills is validate-data, which a user invokes this way:

```
/validate-data <analysis to review>
```

The skill reviews an analysis for accuracy, methodology and potential biases before the work reaches stakeholders. It produces a confidence assessment and suggestions for improvement.

Four situations call for it: reviewing an analysis ahead of a stakeholder presentation, spot-checking calculations and aggregation logic, verifying that the results of a SQL query look right, and assessing whether the data actually supports the conclusions.

The skill gives Claude a workflow of eight steps. It begins with a review of methodology and assumptions, then runs a pre-delivery QA (quality assurance) checklist and checks for common analytical pitfalls. The fourth step verifies calculations and aggregations, the fifth assesses visualizations, and the sixth evaluates the narrative and conclusions. The final two steps suggest improvements and generate the confidence assessment.

That assessment uses three levels. "Ready to share" describes an analysis that is methodologically sound, has verified calculations and notes its caveats, with only minor suggestions and nothing blocking. "Share with noted caveats" describes one that is largely correct but has specific limitations or assumptions that stakeholders must be told about, and the required caveats are listed. "Needs revision" applies when the review finds specific errors, methodological issues or missing analyses to address before sharing, and the required changes are listed in priority order.